**Q: I'm finished with a project. Do I have to wait for Claude Code's automatic cleanup to clear out its session history?**

No, you can run `claude purge` to remove it early:

```bash
claude purge
```

That command deletes a project's transcripts, the saved records of its Claude Code sessions, along with related state. Left alone, transcripts age out under Claude Code's retention sweep rules, with a default retention of 30 days that the `cleanupPeriodDays` setting can change.

Don't reach for `claude rm <id>` for this job. It deletes a background session but leaves that session's transcript on disk. If there is a conversation you may want to read later, save it with `/export` before you purge.